**Q: If I paste a paragraph that reads like a voiceover, how does Claude know whether I want it said aloud in the QuickDesign video or just used as guidance?**

It asks you. The QuickDesign skill (quickdesign plugin, anthropics/claude-plugins-community) tells Claude that when a user gives a paragraph of speech-style text, it should ask once: "Should the character SPEAK this (audio on, dialogue-matched), or use it as direction only?" In the first option, audio is on and the dialogue is matched to your text. In the second, the paragraph serves only as direction for the video. Claude is told to skip the question on regeneration requests where the intent is already obvious.